**Q: I've been writing software for years and I dislike black boxes. When Claude builds one of these AI-powered artifacts, is the logic hidden from me?**

It isn't hidden. For Claude-powered artifacts, the apps in the Claude app that interact with Claude through an API, Anthropic's July 25, 2025 article says that Claude "writes real code that orchestrates complex AI functionality." As the creator, you can see that code, modify it, and share it freely. Anthropic also lists seeing, forking, and customizing any artifact among the things users can do, so the code behind the app stays open to inspection and change.